Safety Case files offer a second way to read and respond to Safety Cases, alongside the Safety Cases API (beta, part of Anthropic's Compliance API). Anthropic can write them to a bucket in your own cloud account. They use the API's field names but drop `type` and `organization_id`, and they add `schema_version`, `transcripts[].object_key` and `derived_data_object_keys`. Safety Notice files, which hold Anthropic's messages, also drop `type` and `organization_id` and add `schema_version`.